**Q: I'm new to the Claude API and starting Claude Academy's "Building with the Claude API" course. What do I actually build in the tool use project?**

You build a reminder system. The project teaches Claude to set reminders for future dates using custom tools, meaning capabilities that you as the developer create and make available to Claude. The target exchange is short. A user says, "Set a reminder for my doctor's appointment. It's a week from Thursday," and Claude responds, "OK, I will remind you."

The request sounds simple, but it exposes several limitations in how Claude handles time and reminders: knowing the exact time, adding durations to dates, and setting the reminder itself. The project solves each of those with a custom tool.